**Q: I'm new to this. Can AnythingMCP link Claude to chat apps? And is there anything for public data, like company registers?**

It covers both. AnythingMCP is a Claude marketplace plugin whose connectors turn APIs into tools Claude can use. Under messaging and social, its listing names Telegram, WhatsApp Business, Discord, Reddit, Pinterest and LINE. Under open data, it names Deutsche Bahn, Destatis, Handelsregister, OpenPLZ, Companies House, Nominatim and NINA. Deutsche Bahn appears in two places on the listing, since it is also counted among the German and European business software connectors. All of these belong to AnythingMCP's 180+ ready-made, one-click connectors.